**Failing closed on a Managed Agents custom tool call**

Faced with a permission it does not recognize, Anthropic's Python reference tool loop for Claude Managed Agents (beta) raises an error and leaves the custom tool alone. It knows four states: `ask` prompts, `allow` runs, and `deny` or `closed` does nothing. Anything else ends in `RuntimeError`. Until a confirmation or a result has been recorded for the call, the state comes from the tool-use event itself, in its `evaluated_permission` field. The loop needs `anthropic` 2.19.0 or later, the first version with permission policies on custom tools, and Python 3.11 or later.

```python
state = states.get(call.id, call.evaluated_permission)
```